**`CLAUDE_CODE_DISABLE_1M_CONTEXT` and the 1M default**

`CLAUDE_CODE_DISABLE_1M_CONTEXT=1` keeps Claude Code's context window at 200K where the default has become 1M. The default changed in Claude Code 2.1.287 on October 1, 2026, when Opus 4.7+ and Fable began using a 1M context window on Bedrock, Vertex, Foundry and the Claude apps gateway, with no `[1m]` suffix required.

```
CLAUDE_CODE_DISABLE_1M_CONTEXT=1
```